A regulatory affairs associate at a small cardiac device company is starting a trial protocol for a product whose name has capital letters and a space in it. She wonders how that name will be handled when the project needs a label that is safe for file management.

The clinical-trial-protocol skill, a Claude Code skill in Anthropic's anthropics/healthcare GitHub repository, covers this in its initialization step, `references/00-initialize-intervention.md`. The step tells Claude to generate a file-safe intervention identifier from the intervention name by converting it to lowercase, replacing spaces with hyphens and removing special characters. Its two examples are "Pembrolizumab" → "pembrolizumab" and "CardioSync Pacemaker" → "cardiosync-pacemaker". The second matches her case: the capitals become lowercase and the space becomes a hyphen. The result is stored as `intervention_id` in the metadata file, while the name as she typed it goes into `intervention_name`.